**Q: Looking over what launch-your-agent generated, the grading rubric doesn't seem to be in my agent's system prompt. That's on purpose, isn't it?**

Yes, it is deliberate. The launch-your-agent skill for Claude Code places the Outcome rubric, the list of criteria a Claude Managed Agents grader checks the work against, in the session kickoff and keeps it out of the system prompt.

The reason is versioning. Agents are versioned, and updating one creates a new version. Because the rubric travels with the kickoff (the `user.define_outcome` event), sharpening it later is free and needs no agent version bump.